Quiet hours or days leave no gaps in the timeline that the legacy Claude Enterprise usage report returns. Each interval of the requested `bucket_width` appears, starting with the oldest, and an idle one simply comes with an empty `results` list. A bucket covers the time from its `starting_at` up to but not including its `ending_at`, both written in RFC 3339 format, and `limit` caps how many buckets one page holds. These buckets make up the `data` array of `GET /v1/organizations/analytics/usage_report` in the Claude API, available on a Claude Enterprise plan with a `read:analytics` key.